Two half-finished prototypes exist for a dependency-upgrade bot: one that talks to GitHub's tool server and one that uses the platform's own tools. The developer has been planning to pass work between them, thinking each agent gets only one kind of tool.

A single agent can hold both. In Claude Managed Agents (beta), the Anthropic Java SDK accepts separate `.addTool(...)` calls for the agent toolset and for an MCP toolset, which exposes a declared MCP server's tools.

```java
var agent = client.beta().agents().create(AgentCreateParams.builder()
    .name("Upgrade Bot")
    .model(BetaManagedAgentsModel.of("claude-opus-5-6"))
    .addMcpServer(BetaManagedAgentsUrlMcpServerParams.builder()
        .name("github")
        .url("https://api.githubcopilot.com/mcp/")
        .build())
    .addTool(BetaManagedAgentsAgentToolset20260401Params.builder()
        .defaultConfig(BetaManagedAgentsAgentToolsetDefaultConfigParams.builder()
            .permissionPolicy(BetaManagedAgentsAutoPolicy.builder().build())
            .build())
        .addConfig(BetaManagedAgentsWebFetchToolConfigParams.builder().enabled(false).build())
        .addConfig(BetaManagedAgentsWebSearchToolConfigParams.builder().enabled(false).build())
        .build())
    .addTool(BetaManagedAgentsMcpToolsetParams.builder()
        .mcpServerName("github")
        .build())
    .build());
```

He runs this once during setup, stores `agent.id()`, and supplies GitHub credentials through a vault on each session.